When an agent in Claude Managed Agents edits a file or executes code, that operation happens on an isolated compute instance, the Container. The reasoning that led to the operation happens somewhere else. Claude and its tool calls form the agent loop, which reaches the container only as a tool-execution workspace and acts on it through those calls. The place that hosts this loop is Anthropic's orchestration layer.